**Q: I added the Engineering plugin in Claude Cowork. I figured /standup is for daily standup notes and /tech-debt is for listing old code to clean up, so neither helps with my retro, right?**

Both help, despite what the names suggest. In the Claude Cowork sprint retro workflow, each of these Engineering plugin skills produces one of the two documents:

- `/tech-debt` drafts the sprint retro from the closed cycle and the team channel.
- `/standup` writes the on-call handoff from the week's alerts and pages.

So run `/tech-debt` when you need material for the retro discussion, and run `/standup` when you need to brief the next on-call rotation. The two come structured to keep discussion themes apart from operational watch-fors.